**Which identity headers does the Claude apps gateway send to a proxy?**

*I'm writing the parsing code on our proxy side. With `forward_user_identity: true` on the upstream, exactly what headers arrive from the Claude apps gateway?*

The gateway adds three headers to every request it forwards to that upstream:

| Header | Value |
| - | - |
| `x-litellm-end-user-id` | The developer's email, when the identity provider (IdP) supplied one |
| `x-claude-gateway-user-id` | The developer's IdP subject, from the token's `sub` claim |
| `x-claude-gateway-user-email` | The developer's email, when the IdP supplied one |

Both email headers depend on the IdP token containing an email, so your code should handle requests that carry only `x-claude-gateway-user-id`. The setting applies to a `provider: anthropic` upstream whose `base_url` is a proxy you operate, on a gateway running Claude Code v2.1.233 or later.